**Q: I'm new to JetBrains tools and keep seeing the name Junie. I assumed it was a third-party agent with no connection to Claude. Is that right?**

No, on both counts. Junie is JetBrains' own first-party coding agent, and Anthropic's case study on JetBrains describes it as powered by Claude. JetBrains launched Junie in April 2025. In the time after that launch, JetBrains observed strong developer demand for an open AI ecosystem. The third-party agent is a different one: Claude Agent, built on Anthropic's Claude Agent SDK, was the first third-party coding agent that JetBrains made available directly inside the IDE. The JetBrains AI subscription includes both Junie and Claude Agent.